**Sending a bearer token to an MCP server from Claude Tag**

When a custom MCP server expects a bearer token, a Claude Tag admin splits the header across the fields of the **Fixed headers** tab (called **No sign-in** if Claude detects that the server needs no sign-in). The token alone goes in the last field. The prefix is `Bearer`, and the header name is `Authorization`. If that token later expires, the admin has to enter a new value.